**Side by side, how do the two responses of a tool exchange differ?**

*I'm building mock responses for tests and want to match Anthropic's `claude-opus-5-6` weather example.*

They differ in their content blocks and their stop reason. In that Claude Messages API example, the first response has a `thinking` block and a `tool_use` block (the tool call), no `text` block, and stops with `tool_use`:

```json
"content": [
  { "type": "thinking", "thinking": "", "signature": "EosnCkYICxIMMb3L" },
  {
    "type": "tool_use",
    "id": "toolu_01T1x1fJ34qAmk2tNTrN7Up6",
    "name": "get_weather",
    "input": { "city": "San Francisco" }
  }
],
"stop_reason": "tool_use"
```

The second response from `claude-opus-5-6` has a single `text` block with the answer and stops with `end_turn`:

```json
"content": [{ "type": "text", "text": "Bring a windbreaker, sunglasses, and water." }],
"stop_reason": "end_turn"
```